A doctoral student named Ingrid is comparing memory add-ons for Claude and wants to know what routines one of them offers beyond storing notes. Her thesis work involves planning, long discussions, pauses of several days and occasional switches to another assistant.

The XMemo plugin in the Claude marketplace includes six skills: audit-progress, brainstorm, checkpoint, distill-session, get-started, and handoff-work. They cover different moments of a project. A newcomer begins with get-started. The brainstorm skill recalls earlier goals and failed approaches before converging on a direction the user approves. With distill-session, an important conversation becomes concise, retrieval-ready outcomes, and checkpoint saves one verified working state for the current project. For moving work between sessions or compatible agents there is handoff-work, while audit-progress checks progress against the approved XMemo plan, checkpoint, decisions and current evidence. Ingrid can match each to a stage of her thesis.